One rejected choice is blocking a whole settings form for a laundry-pickup startup. The admin wants half of it saved today and can sort out transcript delivery next sprint.

On Claude Platform, Enterprise Frontier Safeguards (EFS, beta) stops the entire save when Anthropic refuses the bucket chosen for Transcripts and Safety Cases. There is a way to save the other setting alone. Open the workspace's **Data retention** page in the Claude Console, keep the Amazon S3 bucket selected under **Sealed Safety Data storage**, and under **Safety Case and Transcript storage** pick **Not copied to your storage**. Then save.

That choice may not appear on the page. If it's missing, the admin should contact the Anthropic account team. Transcripts and Safety Cases always go to the same bucket, so one can't be selected without the other.